**Two patterns that raise at runtime in `anthropic` 2.0.0**

Most message-type changes in the Anthropic Python SDK v2 touch only type checking, but two patterns raise a `TypeError`. One is constructor-style use, as in `MessageParam(role="user", content="Hello")`. The other is a class that inherits from `MessageParam` or `BetaMessageParam`. Both names became unions, where v1 had a single `TypedDict`. For the class, choose a per-role base like `UserMessageParam`. For the call, use an annotated dict:

```python
message: MessageParam = {"role": "user", "content": "Hello"}
```